US and Global are the two inference geographies, or areas where model inference can run, that Claude Platform on AWS supports.

| Geography | Where inference runs | Pricing |
| --- | --- | --- |
| US | Stays within US data centers | 1.1x multiplier |
| Global | Can route to any Anthropic-operated data center worldwide | Standard |

A request selects one through the `inference_geo` parameter on Claude 4.6 and later models, or through its workspace's default.